The `/hookify` command of the hookify plugin tells Claude, once rule files are written, to show the user which files were created and what each rule triggers on. Claude is then to list the files to verify that they are in the correct location. The command's sample summary reads:

```
Created 3 hookify rules:
- .claude/hookify.dangerous-rm.local.md
- .claude/hookify.console-log.local.md
- .claude/hookify.sensitive-files.local.md

These rules will trigger on:
- dangerous-rm: Bash commands matching "rm -rf"
- console-log: Edits adding console.log statements
- sensitive-files: Edits to .env or credentials files
```